**What a task budget measures**

Task budgets are a beta feature of the Claude API, enabled with the beta header `task-budgets-2026-03-13` on supported models such as `claude-opus-5-6`. A developer places a `task_budget` object inside `output_config` to tell Claude how many tokens it has for an agentic loop, and the server shows the model a countdown of what is left.

The unit of account is the material Claude sees: its thinking, its tool calls, the tool results returned to it, and text. The size of the request body plays no part in the calculation. This distinction matters because an agentic client resends the whole conversation each time it calls the API, so every payload is larger than the one before it. The countdown does not follow that growth. It falls only by what is new in a request, which means the tokens Claude generates and any content that Claude has not encountered yet. A message that first appeared in an earlier request of the same turn was charged then, and sending it again costs nothing further against the budget.

Tool output belongs to the category of new content. When the client runs a tool and appends a `tool_result` block to the history it resends, those tokens are deducted, together with whatever Claude writes in that request.

All of this happens inside one agentic turn, defined as everything Claude does in response to a user message that carries no tool results. A turn may need several requests. The opening request delivers the user message, and Claude may stop with `stop_reason: "tool_use"`. Each later request repeats the history with a tool result added, until Claude stops with `stop_reason: "end_turn"`. Those requests share a single countdown.